Swapping a model name looks like a one-line change to the developer of a screenplay-feedback tool, who wants to try Claude Opus 5.6. His organization already has an agreement that data isn't kept, and he wonders whether the swap affects it.

It can. On Claude Models on Google Cloud (Anthropic managed), the Claude API run by Anthropic and reached through a Google Cloud project, such an agreement is a zero data retention (ZDR) arrangement, and it might not apply to every model. Claude Opus 5.6 is one of the Covered Models, a group that requires 30-day data retention unless the organization qualifies to use them under ZDR.

He asks the Anthropic account representative whether the organization qualifies. If it doesn't, he has two options for workloads that need ZDR: keep them on a model without this requirement, or look at the other ways to use a Covered Model.